**Telling model calls from code calls**

When an agent's tools can be invoked by the model or by code that Claude wrote, the application may want to know which one issued a given call, for example to print it in a log line. Under Programmatic Tool Calling (PTC) on the Claude API's beta messages API, calls from the model are labeled `direct`. Calls from the code execution environment were labeled `code_execution_20250825` in the Claude Cookbook's Python tutorial (November 24, 2025). The label is found in the `caller` field of the `tool_use` block, named `block` here:

```python
caller_type = block.caller["type"]
```